**Our GitHub org gets new repositories all the time, and somebody has to remember to tick each one for Code Review. Any way to just cover everything?**

Look in the Code Review admin settings. The Claude Code 2.1.304 release, dated October 19, 2026, added an option there to review every repository in a GitHub organization, with no need to select them one by one. The option also covers repositories added to the organization later, so a new repository falls under Code Review without anyone returning to the settings to pick it.